# Decision Guide: What a Small Business Plugin Skill Does Before Drafting

When a skill in Anthropic's Small Business plugin is about to write an email, reply or caption in the business owner's name, the shared file `voice-profile.md` sets out what comes first. A skill's SKILL.md points to it with the relative path `../../shared/voice-profile.md`, and Claude is told to read it before writing on the owner's behalf. The next move depends on what the file and the owner can supply.

**A profile is already recorded.** Use it. The file warns against rebuilding on every run, which costs the owner time and causes the voice to drift between skills in a way owners spot immediately.

**The Profiles section is still empty.** This is the state the plugin ships in: the file includes only a worked example for a sample owner, not a real profile. The first real one is built and written into the Profiles section at the end of the file. Pick the highest-ranked material on hand:

- Can the owner's sent mail to customers and prospects be used? Take 15 to 30 messages. The file ranks this first and says nothing else comes close.
- If not, logged CRM emails and notes rank second.
- The owner's website, newsletter or social posts rank third.
- Fourth come three examples the owner pastes in and says they were happy with.

**No sample of the owner's writing exists.** Claude should tell the owner plainly and ask for three emails they were happy with. It should not guess. According to the file, a guessed voice produces exactly the generic copy the owner came to avoid, and trust is won or lost on the first draft.